**A string that looks like it needs updating**

Gareth maintains a checklist for the day his company moves its wine-recommendation agent to a newer model. While searching the Python code for values to change, he finds a string ending in eight digits inside the tools list and adds it to the checklist.

He can take it off. In Claude Managed Agents, which is in public beta, `agent_toolset_20260401` is the API identifier of the built-in agent toolset, the set that includes the file tools an agent uses to read and write memory. It is not a model alias, so it does not need updating when newer models ship.

```python
tools = [
    {
        "type": "agent_toolset_20260401",
        "default_config": {
            "enabled": True,
            "permission_policy": {"type": "always_allow"},
        },
    }
]
```

The model is chosen separately, through the `model` argument of `client.beta.agents.create` in the Anthropic Python SDK, with a value such as `claude-sonnet-4-6`.